**Asking Claude for a status report mid-task**

Users watching a data-cleanup agent want to know how far it has gotten, yet the agent may go on calling tools without a word. An application on Claude Platform can step in and request an update from Claude. The mechanism that Anthropic's example uses for this request is a turn-scoped system message, which the application sends once it notices that the tool-calling agent has gone quiet.